Running many agents in the background and merging what they return is work that a program can coordinate. In Claude Managed Agents, the agent can write that program itself. Multiagent orchestration, the feature through which a session's agent passes work to other agents, includes this capability under the name dynamic workflows.